A data engineer at a museum network is copying every Slack attachment of a Claude Tag Bundle into an inventory table. She tried counting pages 1, 2, 3 in her loop and has no idea when to stop.

The Claude API's beta List Bundle Targets endpoint, which lists the organization-owned Slack channels and workspaces a Bundle is attached to, pages by cursor. Each response carries a `next_page` value. To fetch the following page, she passes that value as the optional `page` query parameter:

```
GET /v1/organizations/claude_tag/bundles/{bundle_id}/targets?page={next_page}
```

The cursor is an opaque string, so she passes it back as received and doesn't build or interpret it. The first request omits `page`. On the last page `next_page` is null, which is the signal for her loop to end.